The figure of 5,000+ in-house counsel is The L Suite's count of the people in its community whose collective knowledge one of the Claude marketplace plugins makes available. By The L Suite's description, that knowledge comes cited and sourced, and it is open to members only. The plugin that provides this connection is called Lloyd.